**Leave `scope` out of the refresh request**

When you build the call that refreshes a customer's OAuth tokens for Linked billing, omit `scope` entirely. A refresh that carries the parameter is rejected by `auth.claude.com` with `invalid_scope`. An app that no longer has `billing:attribution` sees that identical error, so a request without `scope` that still fails this way points to the app's scopes. The customer's tokens survive in both cases, and the refresh can be repeated after the fix. Linked billing is part of Claude Platform OAuth, a Beta Service.